# Questions and answers: approval, the Compliance API, and CMEK

Access Transparency is Anthropic's record of human views of an organization's covered content by Anthropic employees. A customer-managed encryption key (CMEK) depends on it in ways that surprise some administrators.

**Why might Anthropic decline to attach our key?**
Two conditions come first. The Compliance API should be turned on, and Anthropic should have approved your organization for Access Transparency. If you don't have both, Anthropic can refuse the attachment.

**Do we have to apply for the approval?**
Not if your organization has Enterprise Frontier Safeguards or Enterprise Data Controls, since both offerings include it. Every other organization asks its Anthropic account representative.

**Our approval came through. Is Access Transparency running now?**
The approval alone doesn't turn Access Transparency on. Attaching the key is a step that can turn it on.

**Suppose we attach the key and later disable the Compliance API. Does recording stop?**
No. Anthropic keeps recording Access Transparency events while the Compliance API is off. What you lose is the ability to read them, because the events can be read only while the Compliance API is on.

**Are the events from that off period gone for good?**
They aren't lost. After you turn the Compliance API back on, its Activity Feed, the feed that delivers Access Transparency events, returns them.